Limits and credentials is the reference topic for the bounds that apply to MCP tunnels in Claude Enterprise, the tunnels through which Claude reaches MCP servers. The limits include two kinds of value: credential lifetimes, meaning how long a credential lasts, and maximums. Consult it when you need either kind of figure for a tunnel. Hostnames, ports, and forward proxy settings belong to a different topic, the tunnel's network requirements.